An identifier that starts with `ekey_` is the tagged ID of an external key config managed through the Anthropic Terraform provider. On Claude Platform on AWS the identifier looks different, because there it is the ARN of an AWS KMS key. Either form appears in the `id` attribute of `anthropic_external_key`, which is read-only, as are `created_at`, `updated_at` and `attachment` (whether any workspace uses the config to encrypt its data).